An environmental health and safety coordinator reviews each morning's stoppages and worries about one case: a record arrives with nothing in the safety column, and everyone assumes the failure was harmless. The `breakdown-to-next-report` skill in Anthropic's Claude for Manufacturing plugin does not read a blank that way. The skill passes a downtime record from `breakdown-diagnosis`, which ranks the likely causes of a failure, to `daily-production-report`, which builds the morning report. In that record the field `safety_flagged` is required, and a missing value is treated as unknown rather than false. For the coordinator, an empty value means the safety question is unanswered, not that the answer was no. The skill names `safety_flagged` as one of two fields that carry weight across the handoff; the other is `duration_minutes`.